**How are skills listed on an agent I fetch from Managed Agents on Bedrock?**

They come back in the `skills` array. In the example response of the Get Agent (Amazon Bedrock) endpoint, called as `GET /anthropic/v1/agents/{agent_id}` in the Claude API beta, the array holds one entry with two keys, a `type` of `sandbox_path` and a `path`:

```json
"skills": [
  {
    "path": "/workspace/skills",
    "type": "sandbox_path"
  }
]
```

That example entry therefore points to a location, `/workspace/skills`. To read it in your own code, check the entry's `type` for `sandbox_path` and take the location from `path`.